Most tool names in Chen Wei's report read normally, but one ends in a long string of hex digits. The developer, who maintains internal tooling for a biotech lab, spends an afternoon trying to decode it back to the original name.

No decoding will work. The Claude API's List RBAC Role Permissions endpoint (Claude Enterprise organizations only) lists what a role grants, and in a `connector_tool` resource the `tool_name` field is the connector tool's published name. When that name contains characters outside `[a-zA-Z0-9_-]`, or collides with a reserved form, the server encodes it as `{prefix}_{32-hex}`: a shortened readable prefix of the name plus a hash. The published name is not recoverable from this form.

The encoded value is stable, so Chen Wei can store it with `connector_id` and compare it between runs, treating the prefix as a hint only.